Step 4 of Task 4 (Chart Generation) in the initiating-coverage skill, from the equity-research plugin in Anthropic's financial-services repository, tells Claude to complete the 25 required charts. It follows the step that builds the mandatory charts and covers everything still left on the required list. Each of these charts has a specific purpose in Task 5. The step sorts them into six groups: Investment Summary, Financial Performance, Company 101, Competitive & Market, Scenario Analysis and Valuation.